**Q: I assumed the budget skill in Amazon Ads Optimizer – Automations.app would just tell me to raise my overall Amazon Ads spend. Is that how it works?**

No, its proposals stay inside the total that has been approved. The skill is `amazon-ads-budget-pacing`, and the plugin's Claude marketplace listing describes it as follows: "Diagnose Amazon Ads campaign pacing and propose budget allocation changes within the approved total."

The description has two parts. One is a diagnosis of how the campaigns are pacing. The other is a set of proposed changes to how the budget is allocated, with the approved total as the limit on those proposals.